**My connector shows "Test link only" after I submitted it. Should I resubmit?**

I requested review for the **Continue with Claude** dialog box, and the **Sign-up with Claude** column in the Claude Console now reads **Test link only**. I took that to mean the request was dropped.

**Answer:** That reading may be wrong. In the signing in with Claude beta, a connector that Anthropic has approved keeps showing **Test link only** until Anthropic turns on the dialog box, and an approved connector shouldn't be submitted again. The status therefore can't tell you by itself whether approval happened. Contact Anthropic support to learn whether yours was approved. A connector that didn't pass has its own status, **Not approved**.